A triage condition like "must disclose to affected parties" implies a commitment, which raises the question of whether the AI policy says the company does this. Such conditions are flagged in CONDITIONAL or APPROVED triage results, alongside newly approved practices that widen policy scope and use case categories that the registry lacks. The classified use case, its assigned tier and its imposed conditions are extracted from each result. Claude is given these steps in the sweep mode of policy-monitor, a skill of the ai-governance-legal plugin in anthropics/claude-for-legal.